"Not a substitute for professional financial advice" is the last of six disclaimers for the Financial Modeling Suite for Claude. The preceding one reads "Professional judgment required for interpretation". Two others concern outside change: market conditions can shift rapidly, and changes in regulation or tax may affect results. The list opens by saying that "Models are only as good as their assumptions" and that future results are not guaranteed by past performance. These warnings come from `creating-financial-models`, a custom skill in Anthropic's claude-cookbooks repository.